**Q: I figured my claude.ai limit only counted what Claude writes back to me. Is that right?**

No, the written response is only one part of it. On claude.ai, in both Chat and Cowork, the usage limit is measured in tokens, which are small units of text that Claude processes. Everything Claude does is measured that way and draws from the limit: reading your prompt, processing files, thinking and writing responses.

So if you attach a spreadsheet and ask for a two-line summary, your limit covers reading the request, processing the file and any thinking Claude does, in addition to those two lines.